# Screen reference: version 1 of the MCP Inspector

The MCP Inspector is the browser-based tool in the Python MCP SDK for testing an MCP server. The Claude Academy course "Building with the Claude API" illustrates it with pictures and video of version 1. This reference describes those version 1 screens. The `mcp dev` command now starts version 2, whose controls differ.

## Reaching the dashboard

In the course's account, the following command starts a development server on port 6277 and provides a local URL:

```bash
mcp dev mcp_server.py
```

The MCP Inspector dashboard loads when that URL is opened in a browser.

## Before connecting

Four items are visible on the version 1 dashboard at this stage:

- The transport type, which is STDIO in the course example.
- The command, which is `uv` in the course example.
- A "Connect" button.
- The status "Disconnected".

Clicking "Connect", located on the left side, starts the MCP server. Version 2 replaces this step with a switch on the server's card that the developer turns on.

## After connecting

The status changes to Connected, and a navigation bar appears with six tabs:

- Resources
- Prompts
- Tools
- Ping
- Sampling
- Roots

Tool testing happens under Tools. For the course's example server, that tab ends up showing `read_doc_contents` and `edit_document`, each with a short description.